Reading the log of an automated review job, a release engineer notices that the step which posts the review printed nothing at all. His instinct is to have the job try again whenever that happens.

The `review-pr-ci` command in the anthropics/claude-cookbooks repository warns against that. It posts its review with:

```
gh pr review $ARGUMENTS --body "YOUR_REVIEW_BODY" --approve|--request-changes|--comment
```

where `$ARGUMENTS` is the pull request number. According to the command file, `gh pr review` produces no output on success. A note marked "Important" tells Claude: "Only run this command once - do not retry if there is no output, as that indicates success."

By that rule, the empty log line is the expected result of a review that was posted, and the right handling is to run the command a single time and stop.